During a test run against an insurance quote form, a click opens a new tab and then the action errors out. Ngozi, the QA engineer who wrote the browser executor for Claude, has built a small queue that remembers such tabs and announces them as newly opened on the next successful action.

She can delete the queue. In the Claude Messages API, the `browser_state` block that describes the browser is allowed only on a non-error `tool_result` answering a browser toolset member `tool_use`, so the failed call carries no such block. A tab opened during that failed call gets no deferred `tab_opened` state change later. It simply shows up in the `tabs` array of the next result, since `tabs` is the full inventory of open tabs rather than a delta. Ngozi lists the tab there with its `tab_id`, `title` and `url`, and adds no `tab_opened` entry for it in `state_changes`.